Dev runs a three-person web agency and watches tooling costs closely. His team's work in Claude Code mixes real feature building, repetitive upkeep on client sites, and small helper jobs. He wants to know which model to use for what.

The default Opus model handles most coding well, so it can stay in place for feature building. Sonnet costs less on routine work, which makes it a candidate for the upkeep. Haiku is a good fit for subagents doing simple jobs; a subagent is a helper to which Claude delegates part of a task.

One of his developers also wants to try Claude Fable 5.2. She switches to it from within a Claude Code session:

```
/model fable
```